While drafting a timeline of AI partnerships with Australian medical research, a science reporter needs to pin down when Anthropic began working with a genomics-focused institute and what form the support took. The institute is the Garvan Institute of Medical Research. Anthropic announced its collaboration with Garvan in March 2026. The support came as a significant investment in Claude credits, and its stated purpose was to support the institute's genomics research. Anthropic's customer Q&A about Garvan calls the investment "significant." For her entry, the reporter records the month and year (March 2026), the two parties (Anthropic and Garvan), the form of support (Claude credits) and the research area it was meant to back (genomics).